# The price of dropped thinking in the Claude API

On Claude models with preserved thinking, among them `claude-fable-5-2` and `claude-sonnet-5-6`, a thinking block becomes invalid when content before it changes. Setting `thinking.block_binding.prefix_mismatch_behavior` to `"drop_block"`, together with the beta header `anthropic-beta: thinking-binding-controls-2026-08-01`, turns the resulting 400 error into a successful request. The API discards the invalid blocks and lists each one in the response's `input_transformations` array.

The success has a price, paid in three ways. First, `claude-sonnet-5-6` and the other models with preserved thinking can spend additional output tokens reconstructing reasoning that they can no longer read. Second, the prompt cache is invalidated starting at the first dropped block and continuing through everything after it. Third, output quality and latency can be affected.

How often the extra cost recurs depends on how often the history changes.

| Pattern | What is lost |
|---|---|
| One change, then none | The thinking from before the change. Blocks produced afterward are kept on later requests. |
| A change on every turn | Earlier turns' thinking, on every turn, so the increase repeats. |

The second row explains why the setting has a limited purpose. It exists to carry existing conversations through while a change is being fixed, and to handle planned drops, for example after a developer replaces history with their own summary. Leaving it enabled to mask a change that the code keeps making means paying the increase again and again. After the invalid blocks are gone from the history, requests no longer need it.

The effect should be measured rather than assumed. Run evals on the actual workload before depending on `"drop_block"`.